**Q: As an everyday user rather than an admin, what would I actually notice in Cowork after the February 24, 2026 update?**

Two changes stand out. First, slash commands in Cowork began launching with structured forms. Anthropic says that running a workflow such as "generate report" or "dashboard" now feels as intuitive as filling out a brief. Second, Cowork gained company branding throughout, including a redesigned home experience tailored to your organization. The two differ in availability: Anthropic made all user experience updates for plugins available to all Cowork users, while company branding was among the features that Team and Enterprise admins can access.